A fitness chain has five regional data rooms, and its infrastructure lead wants the connection between Claude and the class-booking tools running in every one of them, reasoning that more copies mean fewer outages.

Claude Enterprise caps this. All installs of one MCP tunnel together may run at most three tunnel clients, counted as one for each pod or host. An install is one copy of the tunnel stack, and a tunnel client is the component that connects and receives requests. Each added Docker Compose host runs one tunnel client, so five hosts would break the limit. On Kubernetes, each pod counts, and the Helm setting `gateway.replicaCount` is 2 by default. The lead could pick three Docker Compose hosts, or one cluster with two pods plus one added host.